A team building a log-analysis product uses Claude on Amazon Bedrock and has been told to obtain Enterprise Frontier Safeguards (EFS). A developer finds the Link account button in Anthropic's Verification Portal and figures that typing in the AWS account ID is the way to begin.

For this goal the standard portal steps don't apply. To get EFS or zero data retention (ZDR) on Amazon Bedrock, the link between the AWS account and the Anthropic organization has to be started from AWS. Each case has its own path:

- **EFS:** follow the procedure for Enterprise Frontier Safeguards on Amazon Bedrock.
- **ZDR for end customers:** follow the procedure for setting up ZDR for your end customers.
- **ZDR for the company's own use:** ask the Anthropic account team how to start.

The developer leaves the portal's button alone and follows the EFS procedure from the AWS side.